status.claude.com shows active incidents, and https://github.com/anthropics/claude-code/issues holds existing Claude Code issues that you can search on GitHub. Both are places to look when Claude Code displays an error that isn't documented, or when the suggested fix for a known error doesn't solve the problem.